Surfacing an error, and not quietly trying credentials that do not match, is the behavior an MCP (Model Context Protocol) client SHOULD show in one specific situation under revision `2026-07-28`. The situation arises when protected resource metadata points to an authorization server other than the one where the client's static credentials were registered. Such credentials are by nature tied to a single authorization server, and MCP refers to them as pre-registered credentials.